# Troubleshooting sub-agents in the Claude Agent SDK (Python)

A sub-agent is a worker that the main agent, also called the orchestrator, launches with the `Task` tool. These entries cover three common surprises.

## Sub-agents run one after another

**Cause.** Parallelism is driven by the prompt and not by code. The SDK runs sub-agents in parallel when the model emits several `Task` calls within a single turn.

**Fix.** Tell the orchestrator in its system prompt to issue the calls together. Anthropic's Agent SDK workshop suggests this wording:

```
When researching multiple topics, spawn a separate researcher for each in the same turn — don't wait for one to finish before starting the next.
```

## A sub-agent ignores something the user said earlier

**Cause.** Only the main agent sees the conversation history. Each sub-agent has its own isolated context window, which receives just the prompt given to `Task`.

**Fix.** Have the orchestrator put the needed details into the `prompt` argument of `Task(subagent_type="...", prompt="...")`. A sub-agent also returns one answer and is discarded once it finishes, so include the details again in any later `Task` call.

## A sub-agent is defined, but it is unclear how to start it

**Cause.** Defining and invoking are separate roles. You define the sub-agent with `AgentDefinition`, just as you define the main agent with `ClaudeAgentOptions`. The agent you invoke, with `client.query()`, is the main one. Invoking the sub-agent is the main agent's job, and it does so on demand through `Task`.

**Fix.** Send your request to the main agent with `client.query()` and let it delegate.